A web technician at a publishing house is handed a screenshot of a code and asked to type it into the company's DNS so Claude can confirm who owns the domain. Retyping from a screenshot would likely fail.

The code is the TXT record value for domain verification, part of single sign-on (SSO) setup for Claude Team plans, Enterprise plans and Console organizations. It begins with `anthropic-domain-verification-` and is longer than what the box on the setup screen shows, so the full value should be taken with the copy button. It is case-sensitive and must be pasted exactly.

At the DNS provider, the technician adds a new TXT record with that string as its Value, alongside existing TXT records and without replacing them. The record's domain must exactly match the domain entered during verification, including any subdomains.